A regional sales director wants to hand her pricing workflow in Claude to the whole field team at once. The team exists as a group in her organization, but it isn't among the choices when she goes to share, so she has started typing in names one by one.

The workflow is a skill, and sharing a skill with a group is available on Claude Enterprise plans only, where it requires the **Share with groups** toggle. A group also needs its own visibility setting, **Share resources with this group**, turned on before it appears as an option. An organization owner is the one who turns that on, so when an expected group is missing, the director contacts her owner and asks them to enable it for the field team.